"Not stated" is the label that the supplier-quote-request skill of Claude for Manufacturing gives to a mandated clause on which a supplier's bid is silent. Such a clause counts as neither accepted nor refused. The skill handles a clause that the bid takes exception to differently: that clause is open until the buyer accepts the exception. In either case the bid stays provisional, which means it has not reached the status "ready for buyer review".